The input cost estimate for a Claude API request is a single multiplication: `input_tokens`, as returned by `client.messages.countTokens` in the TypeScript SDK, times the model's price per input token. Two limits apply. The result is an estimate, and it covers input only, so the tokens that the model generates are outside it. The example uses `claude-opus-5-6`, whose input price of $4 per 1M tokens is $0.000004 per token.

```typescript
const countResponse = await client.messages.countTokens({
  model: "claude-opus-5-6",
  messages: messages, // the planned conversation
  system: system, // the planned system prompt
});
const estimatedInputCost = countResponse.input_tokens * 0.000004;
```